**Our stack is on Fly.io, and another team uses E2B. I thought only Cloudflare, Daytona, and Modal had guides for self-hosted Claude Managed Agents sandboxes. True?**

No, those three are part of a longer list, and both of your platforms are on it. Eleven providers publish their own guides for self-hosted sandboxes, the beta feature that runs an agent's tool calls in infrastructure you control:

- AWS Lambda MicroVMs
- Blaxel
- Cloudflare
- Daytona
- E2B
- Fly.io
- GKE Agent Sandbox
- Modal
- Namespace
- Superserve
- Vercel

Each guide comes from the provider and covers that provider's platform. A platform that's missing from the list can still be used, because the worker process that executes tool calls can be built on any sandboxing platform. For Kubernetes, use the Helm chart.